**`/v1/organizations/webhooks`: POST and GET**

`/v1/organizations/webhooks` is the base path of the Claude API's beta organization Webhooks API, and it serves two operations, distinguished by HTTP method. A `POST` to it creates an organization webhook endpoint. A `GET` to it lists the organization's webhook endpoints.

```
POST /v1/organizations/webhooks
GET  /v1/organizations/webhooks
```

The first operation is named Create Organization Webhook Endpoint and the second is named List Organization Webhook Endpoints. Neither path contains a webhook endpoint ID.